An aquarium water-chemistry helper gives Claude Opus 4.6 a fixed number of tokens to reason with before it suggests a dosing schedule. Every call returns normally, so its developer wonders why a teammate marked the setting as technical debt.

Both observations are correct. The fixed allowance is extended thinking, which a Claude API request turns on with `thinking.type` set to `"enabled"` and a `budget_tokens` value. Claude Opus 4.6 and Claude Sonnet 4.6 still serve such requests, but extended thinking is deprecated on both models, and the requests should move to adaptive thinking. To make the move, delete `budget_tokens`, change `thinking.type` to `"adaptive"`, and control depth through `output_config.effort`. The change is also needed for any later upgrade, because Claude 4.7 and later models answer `"enabled"` with a 400 error.